Some frost warnings texted to orchard growers have gone wrong since the alert service moved to Claude Haiku 5.5. The service asks the model to turn a forecast into one sentence, takes the first piece of the response, and sends it. Nothing in the request asks for reasoning, so the developer is puzzled that the first piece isn't always the sentence.

Claude Haiku 5.5 has adaptive thinking on by default, meaning that the model decides when and how much to think even if the request never mentions thinking. A response can therefore begin with one or more `thinking` blocks ahead of the answer. This is a behavior change from Claude Haiku 4.5. The repair is to select content blocks by their `type` field instead of by position: loop over the blocks, skip those whose `type` is `thinking`, and send the text.